**Is setting compaction once at thread creation enough?**

*Q: Since a Claude message thread keeps state on the server, I assumed I configure compaction on the first request and drop it afterwards to keep payloads small.*

That won't work. For threshold compaction (beta) on a message thread, every request must carry the `compact_20260112` edit together with two beta headers, `message-threads-2026-08-12` and `compact-2026-01-12`. This starts with the create request and applies to each later one. The edit and headers are fixed fields of the thread, so send identical values throughout, and that includes the `trigger` if you set one. On a thread, the edit must have `pause_after_compaction` set to `true` and no `instructions`; other forms return a 400 error.